# Worked example: running the Excel Demo's Python scripts

Priya has cloned Anthropic's Excel Demo, a Claude Agent SDK sample app for local development only, and wants to see how Python generates spreadsheets before she studies the desktop interface. She has Python 3.9+ installed, as the examples require, and her terminal is in the `excel-demo` folder.

Her first job is a virtual environment, an isolated place for the examples' Python packages. The scripts are in `agent/`, so she creates it there:

```bash
cd agent
python -m venv .venv
source .venv/bin/activate
pip install -r requirements.txt
```

A colleague on Windows runs the same sequence with one change, activating the environment with `.venv\Scripts\activate`.

With the packages installed, Priya tries the fitness example:

```bash
python create_workout_tracker.py
```

This is the Workout Tracker. It produces a fitness log with multiple sheets and automatic summary statistics.

Next comes the finance example:

```bash
python create_budget_tracker.py
```

The Budget Tracker builds a spreadsheet for financial tracking, and it uses formulas and data validation.

Priya also wants to learn how a generated sheet gets its appearance. The Python examples in `agent/` cover that too, with custom spreadsheet generation that includes styling, borders and conditional formatting. The Python library that the demo uses is openpyxl, so when she meets an unfamiliar library call in a script, she looks it up in the openpyxl documentation at openpyxl.readthedocs.io.